**Troubleshooting: weak legal summaries from Claude**

These entries cover problems that a team might find when reviewing Claude's summaries of contracts and other legal documents.

**Symptom: the summary leaves out the details you wanted.** No document has just one correct summary, and choosing what to include can be difficult for Claude without clear direction. Work out the specific information you want and state it. Ideally this happens before the workflow is built.

**Symptom: reviewers cannot check where a legal point came from.** Claude can be prompted to include accurate citations for every legal point it references, so add that request to the prompt. Citations make it easier for legal professionals to review and verify the content. Proper attribution is crucial to a legal summary's credibility and to its compliance with legal standards.

**Symptom: summaries run long, or short ones drop something important.** Both outcomes miss the success criterion called conciseness, which asks for the essential points of the document with no loss of important details.

**Symptom: summaries in one batch are organized differently from each other.** The criterion at stake is consistency. Across multiple documents, the structure and approach of each summary should stay the same.

**Symptom: non-lawyers find the text confusing.** Check it against readability. The writing should be clear and easy to follow, and when the audience is not made up of legal experts it should be free of jargon that could confuse them.

**Symptom: one side's argument gets kinder treatment.** This falls under bias and fairness, the criterion that a summary give an unbiased, fair picture of the legal arguments and positions.